Six skills cover capital calls, contact imports, data rooms, document coverage, entity org charts and investor tearsheets in one Claude marketplace plugin. Their exact names are capital-call-follow-up, contact-import, data-room-builder, document-coverage-audit, entity-org-chart and investor-tearsheet. Alongside them comes a connector called Junipersquare that points to mcp.junipersquare.com. The plugin that includes this set is Juniper Square.